A diagnostic report that contains a `verdict` line and lacks a `no_verdict` line confirms that the provider reviews Auto mode actions for the tested model in Claude Desktop on 3P with Amazon Bedrock. Administrators want this result for every user-selectable model before February 16, 2027, when Claude Code's built-in safety check ends, so that Auto mode keeps working. The report comes from the procedure "Test Auto mode checks on one device", begun at **Start a Code session in Auto mode**.